**`Executors.newCachedThreadPool()` or `Executors.newVirtualThreadPerTaskExecutor()` for `completionExecutor`**

These two `java.util.concurrent.Executors` factory methods are the choices for an Anthropic Java SDK client whose async callbacks block. `newVirtualThreadPerTaskExecutor()` relies on virtual threads, which require Java 21 or later. `newCachedThreadPool()` is the substitute on earlier versions. Either result goes to `completionExecutor`, a builder method in the latest version of the SDK. If the executor is an `ExecutorService`, closing the client shuts it down. The Java 21 form:

```java
AnthropicClientAsync client = AnthropicOkHttpClientAsync.builder()
    .fromEnv()
    .completionExecutor(Executors.newVirtualThreadPerTaskExecutor())
    .build();
```